**Inherited a Ruby codebase that uses Claude Managed Agents, and I'm tidying up. How do I see which environments exist, look closely at one, and throw away a leftover session?**

Three calls in the Ruby SDK's beta namespace cover that tidy-up:

```ruby
require "anthropic"
client = Anthropic::Client.new

environments = client.beta.environments.list
env = client.beta.environments.retrieve(environment.id)
client.beta.sessions.delete(session.id)
```

Start with `environments.list` for the overview. When one of them deserves a closer look, pass its ID (environment IDs begin with `env_`) to `environments.retrieve`, which fetches that single environment. Sessions are removed through a different namespace, `client.beta.sessions`, whose `delete` method takes the session's ID as its argument. If you later want to delete an environment too, remember that `environments.delete` works only when no session references it.